**Q: I assumed `awsAuthRefresh` runs every time I launch Claude Code on Amazon Bedrock, but my command never fired at startup. Is it broken?**

Probably not, because `awsAuthRefresh` is not a startup hook. Claude Code runs the command in that setting only when it detects that your AWS credentials have expired. Detection happens in one of two ways: locally, from the credentials' timestamp, or when the API returns a credential error. After the command refreshes the credentials, Claude Code retries the request with the new ones. If your credentials were still good when you launched, there was nothing to trigger it. The setting that does run at session start, and again on each credential reload, is `awsCredentialExport`.